The /monday-brief skill, from the Claude for Small Business plugin, builds its one-page brief with one section for each connected tool. Connect a single tool and the brief has a single section; every tool added after that fills in one more. The skill also notes which tools it read from, so the owner can go back to the originating system and verify any number that appears on the page.